The pricing method of the proposal-builder skill, in Anthropic's small-business plugin, advises splitting a price into lines that the customer recognizes as decisions, without itemizing down to fasteners. Its good example lists equipment (5 rooftop units, installed) at USD 14,800, electrical and controls at USD 2,100, a roof access allowance at USD 900, and permit and inspection at USD 850, for a total of USD 18,650. A single number invites a single objection, the method says, while lines like these invite a conversation about scope.